**When background tasks use the default Haiku model through a gateway**

An Anthropic Console key coming from `ANTHROPIC_API_KEY` or `apiKeyHelper`, with `ANTHROPIC_AUTH_TOKEN` left unset, leads Claude Code to run background tasks like session titles on the default Haiku model. Without that combination, the main model handles them. These are the rules for a gateway reached through `ANTHROPIC_BASE_URL`, the Anthropic Messages format, and they are overridden when a model is pinned with `ANTHROPIC_DEFAULT_HAIKU_MODEL`.